**Where does a Skill go in a Claude Messages API request?**

*I went looking for the right spot to declare an Agent Skill and guessed the `tools` array, next to my other tools. Is that it?*

Not quite. The `tools` array carries the code execution tool, which Skills require, but the Skills themselves are declared in the `container` parameter, inside its `skills` list. Every entry in that list needs a `type` and a `skill_id`. A third field, `version`, is optional and pins the Skill to a particular version. Here is the argument in the Python SDK:

```python
container={
    "skills": [{"type": "anthropic", "skill_id": "pptx", "version": "latest"}]
}
```

Custom Skills use the same three fields, with `custom` as the `type`.